**If I detach a Bundle from a Slack channel and attach it again later, the `id` in `anthropic_beta_claude_tag_bundle_targets` will be a new one, won't it?**

It won't. In this data source of the Anthropic Terraform provider (`anthropics/anthropic`, public beta), each item's `id` identifies a Bundle Target, the attachment of a Bundle to a Slack channel or workspace. The same Bundle and target always give the same `id`, and that holds after a detach and a new attach. The value is also unique, since no two Bundle Targets have the same one. It starts with `btgt_` and is opaque, so treat it as a whole string and don't parse it for meaning.